**Did Cogent just default to Claude, or was there a real bake-off between model providers?**

There was a comparison. The cybersecurity startup Cogent tested multiple model providers against its own internal, security-focused benchmarks, and the deciding factor was how models performed on complex, multi-step agentic workflows, where a model works through a task by calling tools in sequence. In Cogent's evaluation, on workflows with 10-15 sequential tool calls, Claude stayed coherent and kept following instructions while alternatives lost context. On the strength of that reliability, Cogent chose Claude Opus and Haiku models for production deployment in enterprise security environments. The Cogent case study on claude.com reports these findings without naming specific model versions.